**What happens to a pending question when I compact?**

*Suppose the newest message in my history is an unanswered user question and I compact right then. Do I show the response in the chat window as Claude's answer?*

Don't display it as an answer, because it isn't one. An on-demand compaction request (beta on the Claude API, header `compact-2026-09-04`) sits outside the conversation's turns and yields a summary with no reply. Anthropic's recipe-app example with `claude-opus-5-6` shows this. The history closes with the user saying "Good. Now suggest field names for Recipe." The response suggests no field names. Its `compaction` block lists the entities agreed so far and then notes, "The user then asked for field names for Recipe." The question survives as part of the summary, and the conversation resumes with a later request that starts with the block and adds your next turn.